**I expected the server to run everything and hand me a final answer, but I got `stop_reason: "tool_use"` halfway through. Did the code fail?**

It paused. In programmatic tool calling on the Claude API, your tools still need your results, so the API stops when Claude's code calls one. The paused response has `stop_reason: "tool_use"`, a `server_tool_use` block named `code_execution` with the Python in `input.code`, a `tool_use` block whose `caller.tool_id` points to that block's `id`, and a `container` object with `id` and `expires_at`.

```json
{
  "role": "assistant",
  "content": [
    { "type": "server_tool_use", "id": "srvtoolu_abc123", "name": "code_execution", "input": { "code": "..." } },
    { "type": "tool_use", "id": "toolu_def456", "name": "query_database", "input": { "sql": "<sql>" },
      "caller": { "type": "code_execution_20260120", "tool_id": "srvtoolu_abc123" } }
  ],
  "container": { "id": "container_xyz789", "expires_at": "2026-01-20T14:30:00Z" },
  "stop_reason": "tool_use"
}
```

Return your result with that container ID so the code continues.